Reference answers in an eval for a Claude application need two separate checks. The first concerns the grader: run the reference through it as a spot-check and confirm that it passes. The second concerns correctness: sample ten cases and independently re-derive their expected answers to confirm the labels. One check asks whether the grader accepts the gold answer, and the other asks whether that answer is right, so neither replaces the other.